Rewriting an insurance-claim intake classifier in Rust, a team decides to stay on the model that its evaluations were run against, Claude 4.6 on Amazon Bedrock. One engineer proposes locking `Cargo.toml` to an earlier SDK version to match the older model.

No such version exists. The official Claude API Rust SDK, in beta, starts at `anthropic` 0.1.0, and the 0.0.x versions are a community crate with a different interface. For Claude 4.6 and earlier on Bedrock, the fix is a header added to the call, and its value depends on the platform module:

| Module | Add to the call |
|---|---|
| `bedrock` | `.header("anthropic-version", "bedrock-2023-05-31")` |
| `bedrock_mantle` | `.header("anthropic-version", "2023-06-01")` |

The team keeps the current crate, checks which of the two modules its client is built from, and attaches the matching `anthropic-version` value to each call that uses Claude 4.6.